A provider whose constrained product exposes a Program Model at Red Team Access or Specialized Access must write down how the model could foreseeably be misused through that product and which controls prevent or detect each route. Compromised credentials that can invoke the model and non-cyber-defensive use are among the routes to cover. The document needs refreshing at least once a year and ahead of any material change, and it goes to Anthropic with every submission. This is the threat model that the Anthropic Cyber Defender Program Requirements demand of Offensive Constrained Offerings; Defensive Constrained Offerings are not subject to it.